**Decision guide: which piece of the Zoom fallback design fits the problem**

This guide maps common situations to examples in the Zoom plugin's distributed meeting fallback reference, part of anthropics/knowledge-work-plugins.

**Webhook signatures must be verified in Express.** Verification needs the raw body, so save it while parsing:

```ts
app.use(express.json({ verify: (req: any, _res, buf) => { req.rawBody = buf.toString('utf8'); } }))
```

**A single call fails now and then.** Wrap it in `retry<T>(fn, opts, isRetriable)`. The options are `retries`, `baseMs` and `maxMs`, so `retries: 4` allows five calls in total, separated by growing `backoff(i, baseMs, maxMs)` sleeps. The `isRetriable` predicate decides whether another attempt is allowed. When it returns false, or attempts run out, the most recent error is thrown.

**Failures keep piling up.** Use `CircuitBreaker`, which pauses calls altogether. By default the fifth recorded failure makes `recordFailure()` set `openUntil` 15,000 ms ahead, and `canCall()` stays false until that moment has passed. The failure count returns to 0 through `recordSuccess()`. Both `threshold` and `coolDownMs` are constructor arguments.

**A webhook event was missed.** Run `reconcileMeetingState(meetingId, hostUserId, deps)`. It calls `https://api.zoom.us/v2/meetings/{meetingId}` using a bearer token from the token broker. A non-OK response leaves the stored state untouched. An OK response overlays Zoom's `status` and `topic` on the state projected from events, keeping the earlier values where the API gives none, stamps `hostId` and `reconciledAt`, and writes the record to the state store.

**Only one instance should run a job.** Call `withLock(lock, key, fn)`. It asks for the key with a 10,000 ms TTL, skips `fn` and returns if another process holds it, and otherwise runs `fn` and releases the lock in `finally`.